The filesystem model of Agent Skills on Claude Platform stores a Skill as a directory of files, and it gives each kind of file a different strength. Markdown instructions, such as `FORMS.md`, offer Claude flexible guidance. Executable code, such as `fill_form.py`, offers reliability. Reference resources, such as a database schema or API documentation, serve factual lookup. An Agent Skill is a package of expertise that Claude uses when relevant, and a single Skill can hold all three kinds side by side.